Searching the `claude.googleapis.com` permissions for one dedicated to session threads turns up nothing, because Claude Models on Google Cloud (Anthropic managed) authorizes thread routes with session permissions. Every thread read uses `sessions.get`: listing threads, fetching a single thread, pulling events from `GET /v1/sessions/{session_id}/threads/{thread_id}/events`, or following `GET /v1/sessions/{session_id}/threads/{thread_id}/stream`. Archiving through `POST /v1/sessions/{session_id}/threads/{thread_id}/archive` uses `sessions.archive` instead. `roles/claude.viewer` cannot do that, as the permission is confined to the Admin (`roles/claude.admin`) and User (`roles/claude.user`) roles.